**Troubleshooting: `ValueError` while iterating a Claude stream with tools (Python)**

*Symptom.* A manual tool loop built on `client.messages.stream()` in the Anthropic Python SDK crashes with `ValueError` in the middle of `for event in stream`. The tools were declared with `"eager_input_streaming": True`, which streams tool inputs as they are generated.

*Cause.* The tool input was JSON that the SDK could not parse at all. With eager input streaming that failure comes out of the stream iterator, so a `try` placed only around `get_final_message()` misses it.

*Why no error result can be sent.* The exception fires before the `tool_use` block is complete. No `tool_use_id` exists to attach a `tool_result` to, so the remedy is to send the same turn again.

*Fix.* Wrap the whole stream and limit the retries:

```python
json_retries = 0

while True:
    try:
        with client.messages.stream(
            model="claude-opus-5-6",
            max_tokens=64000,
            tools=tools,
            messages=messages,
        ) as stream:
            for event in stream:
                if event.type == "text":
                    print(event.text, end="", flush=True)
            response = stream.get_final_message()
        json_retries = 0
    except ValueError:
        json_retries += 1
        if json_retries > 2:
            raise
        continue
    ...  # stop_reason checks and tool execution
```

Every failure adds one to the counter, and the exception is re-raised when the count passes 2. A turn that streams successfully sets it back to 0, since the limit applies to consecutive failures of a single turn and not to the whole conversation. API errors are not `ValueError`, so they pass straight through this handler.

*A related failure that raises nothing.* The SDK's parser is tolerant. For malformed JSON, for instance an unescaped quote inside a string, it can hand back an input that is silently cut short or has wrong types. Catching `ValueError` does nothing for that case: check `block.input` before calling the tool.